Tomás, a construction estimator, has pressed Retry three times this morning, and the Claude pane in his Outlook still reports "Couldn't connect to Microsoft Graph". He is about to send IT a vague message that says only "it's broken".

Claude for Outlook, the add-in he is setting up, gives him something more useful to send. It reads mail and calendar data through Microsoft Graph, which needs a one-time consent for the whole organization. When the error survives a retry, Tomás should ask his Microsoft 365 administrator whether that Microsoft Graph consent has been completed.

What he attaches depends on the screen. If it shows "Copy error for support", he selects it and sends the administrator the copied text. If it shows "Copy link for your admin", he sends the link. Meanwhile, "Continue without mailbox access" lets him use Claude, with triage, search, and free/busy lookups off until the connection works.